**Why a zip file from another agency deployment doesn't import**

Data exported from Claude Desktop in one Claude for Government deployment is meant to be imported in that same deployment, which is called a tenant. If you pick a file that was exported elsewhere, Claude Desktop reports that the export was made in another organization, and the fix is to choose a file exported in your own tenant. The import compares the tenant you're signed in to with a label on the export zip file, and that label is the exporting tenant's ID.